**Q: Reviewing a colleague's pull request. They wrote `batch.processingStatus() == MessageBatch.ProcessingStatus.ENDED` for a Claude batch job in Java. Approve?**

Ask for a change. In the Anthropic Java SDK's support for the Message Batches API, `processingStatus()` returns an instance of a class. It is not a Java enum, despite the uppercase `ENDED` constant, so the comparison has to use `equals`:

```java
if (batch.processingStatus().equals(MessageBatch.ProcessingStatus.ENDED)) {
    System.out.println("Succeeded: " + batch.requestCounts().succeeded());
}
```

Here `batch` is the `MessageBatch` returned by `client.messages().batches().create(...)` or `client.messages().batches().retrieve(batch.id())`. The same rule applies to a polling loop, whose condition should be the negated form, `!batch.processingStatus().equals(MessageBatch.ProcessingStatus.ENDED)`, so that the loop keeps waiting until the batch has finished.